Organization admins who distribute a Claude plugin (a group of files that teaches Claude a specific job) have two ways to roll it out. An admin can make the plugin available so that people choose to install it, or can have it installed by default. Plugins distributed this way usually come from a private marketplace that the admin manages. A procurement plugin, for instance, could be offered as an optional install or placed on members' setups automatically.